In both its patent and civil modes, the `/claim-chart` skill of Anthropic's claude-for-legal repository always calls for a markdown table. There is one table per claim, defense or patent claim, per target. The output is prepended with the work-product header taken from the `## Outputs` section of this file:

```
~/.claude/plugins/config/claude-for-legal/litigation-legal/CLAUDE.md
```